# Troubleshooting: `cma-server check-gateway` exits with code 1

**Applies to:** self-hosted Claude Managed Agents, when testing an MCP gateway that verifies agent identity tokens (short-lived JWTs that your server signs to name an agent).

`check-gateway` probes the gateway with both valid and invalid tokens:

```bash
./cma-server check-gateway -config check-gateway.yaml -agent agent_011CYm1BLqPXpQRk5khsSXrs \
  -url https://mcp-gateway.example.com/tickets
```

**Read the output first.** Every request sent produces one line showing the gateway's answer. On failure, a line beginning with `check-gateway:` states the problem and the exit code is `1`. Success shows a line beginning with `check-gateway: PASS` and exit code `0`.

**Then work through these checks.**

1. *Settings file.* The command takes a file of its own. It should contain only the `mcp` and `agent_identity` sections copied from the server's settings, along with `limits.mcp_call_timeout` when the server sets it.
2. *Key path.* A copied `key_file` still holds the server's path. Point it at the key on the machine running the command: for example `./agent-identity/signing-key.pem`, or `./compose/agent-identity/signing-key.pem` if you moved the directory into `compose`.
3. *Key ownership.* Run the command with `sudo` when root owns the key.
4. *Agent ID.* The value of `-agent` has to be an agent that the gateway allows.
5. *Key set location.* The gateway should use the keys at `<issuer>/.well-known/jwks.json`, where the issuer is the URL at which you publish public keys. If your server sets `jwks_uri`, the keys are at that URL instead.
6. *Key selection.* The gateway must verify with the key whose ID equals `kid` in the token's header, using `RS256` for an RSA key.